**Q: My parser for Claude API responses keeps blocks whose type is `thinking`, `text` or `tool_use`. That covers everything reasoning-related, right?**

It misses one kind. Claude's responses can contain two types of thinking block: `thinking` and `redacted_thinking`. A filter that recognizes only the first will discard the second. This matters most in a tool loop. If your code keeps `thinking` and drops `redacted_thinking` when returning a tool result, the turn is incomplete and can return a 400 error. The reliable approach is to send the assistant message back whole, with blocks of both kinds in their original order. The tool runner returns the blocks for you if you'd prefer not to handle this yourself.